**`skills/get` in the MCP Skills extension**

`skills/get` is the method of the Model Context Protocol (MCP) Skills extension, `io.modelcontextprotocol/skills`, that fetches one skill entry by URI. A skill is a directory containing a `SKILL.md` file, and the request passes that file's URI in `params.uri`. The URI may come from a user, from another skill, or from server instructions.

```json
{
  "jsonrpc": "2.0",
  "id": 2,
  "method": "skills/get",
  "params": {
    "uri": "skill://code-review/SKILL.md"
  }
}
```

The example uses protocol revision `2026-07-28` or later. It omits `_meta` for brevity, but every real request MUST include the required request metadata.